For adding BYOC phone numbers, the Zoom Phone API uses a POST request to a dedicated path. Listing phone numbers, reading a single number and updating a single number happen under a different path, with `phoneNumberId` identifying the number in the last two cases. The endpoint inventory in the Zoom plugin of Anthropic's knowledge-work-plugins repository gives these methods, paths and operation IDs.

```
POST  /phone/byoc_numbers              addBYOCNumber
GET   /phone/numbers                   listAccountPhoneNumbers
GET   /phone/numbers/{phoneNumberId}   getPhoneNumberDetails
PATCH /phone/numbers/{phoneNumberId}   updatePhoneNumberDetails
```